**Q: Where do I look up my Anthropic API rate limits? I've been hunting around and have no idea what the screen is called.**

Look for the Rate Limits tab in Anthropic's Developer Console. That location comes from a reference answer, meaning an expected response used for grading, in the evaluation set of the Claude Cookbook "Retrieval augmented generation" guide from July 2024, so it describes the console as of that time. You may also see the name "Claude Console": a generated answer in the guide's recorded run used it, and the judge model, Claude 3.5 Sonnet, treated it as a minor terminology difference for the same dedicated Rate Limits tab.